# Troubleshooting Claude Tag in Slack: lost context and missing files

**Symptom: you asked how a task was going, and Claude knew nothing about it.**

The question probably went into a new thread. With Claude Tag, asking in a new Slack thread starts a second session, and that session has no knowledge of the first one. Return to the thread where the task is running and reply there:

```text
Status check — what's done and what's left?
```

This reply reaches the session doing the work, which has the full context. No `@Claude` mention is needed, because Claude is already working in that thread.

If the task was one of several that Claude fanned out into one thread per task, check that you picked the right thread. Each of those threads runs its own session in its own sandbox, which is what lets the tasks proceed simultaneously and be reviewed individually. Ask about a task in the thread that holds it.

**Symptom: a file that Claude wrote earlier is gone.**

The Slack thread lasts, but the isolated workspace behind it does not. That workspace is subject to idle recycling, and files that exist only there don't survive it. Two kinds of output do survive: whatever Claude posted to the thread, and whatever it pushed to a branch. To protect unfinished work, reply in the thread while Claude is working:

```text
Post the draft to the thread, or commit and push what you have, then keep going.
```